# The life of an External Storage record, status by status

Enterprise Frontier Safeguards (EFS), a beta offering, can keep a workspace's Sealed Safety Data in a Google Cloud Storage bucket that you own. The Admin API represents that bucket with an External Storage, which is Anthropic's record of the bucket and not the bucket itself. Its `status.type` tells you how far setup has gone and whether the record can still be removed.

**`pending_configuration`.** A newly registered record starts here. You build the bucket with the Terraform file and wait 10 minutes for the grants to take effect.

**`available`.** Activation asks Anthropic to check the setup. The request names the record by ID and carries no body. In the Python SDK:

```python
client = anthropic.Anthropic()

storage = client.beta.organization.external_storage.activate(
    "estrg_01SDCCSbTxrXDpWc1phhtcfK"
)

print(f"status: {storage.status.type}")
```

The status changes to `available` when all checks pass. An admin who clicks **Test setup** in the Claude Console sends this same request.

In either of these first two statuses, no workspace has ever used the record, so `client.beta.organization.external_storage.delete(...)` can remove it. The deletion is immediate. It doesn't touch your Google Cloud project, where the bucket and Anthropic's grants remain.

**`active` and `draining`.** Use by a workspace ends the option to delete. From that point the record stays `active` or `draining`, and detaching the last workspace does not bring it back to a deletable status. A delete request fails with `error.details.error_code` set to `external_storage_in_use`, and the next step is to contact your Anthropic account team.